Ten minutes into a bulk run of horoscope-style messages for a houseplant reminder app, the developer spots last season's campaign name in the prompt and stops the job. Her next worry is paying for thousands of messages that were never written.

With the Message Batches API, a request that could not be sent to the model before the user canceled the batch gets the result type `canceled`, and it is not billed. The label applies request by request. A canceled batch passes through the `processing_status` value `canceling`, finishes as `ended`, and might hold partial results for requests processed before the cancellation. After it ends, the Python SDK shows how many were stopped in time:

```python
import anthropic

client = anthropic.Anthropic()
batch = client.messages.batches.retrieve("msgbatch_01HkcTjaV5uDC8jWR4ZsDV8d")
print(batch.request_counts.canceled)
```